**Q: I'm using the MCP Inspector over SSH on a headless Linux box. I assumed my tokens always go to the keychain, or that it would at least ask me first?**

Neither holds. When MCP Inspector v2 can't reach the OS keychain, it falls back automatically to `~/.mcp-inspector/secrets.json`, and that file is unencrypted unless you supply a key. This happens on Linux without libsecret or a running Secret Service, on a headless server or SSH session with no D-Bus session, and on Android/Termux.

The switch is easy to miss, since only two things signal it: a warning printed to stderr when the store is selected, and a footer in the web client's settings dialogs.